**I've tried a few online retirement calculators. Isn't asking Claude Opus 5.5 basically the same thing with a chat box on top?**

No. Most calculators handle variables such as tax brackets, withdrawal sequences (the order in which you draw from your accounts) and Social Security timing as if they were independent. Claude Opus 5.5 connects them and reasons through how they cascade over decades.

The order of work matters too. Before it builds anything, Claude Opus 5.5 reads across the full set of financial documents you provide and synthesizes them. Its results still depend on those documents, so review any strategy with a qualified financial professional before acting on it.